# Troubleshooting the Claude Security GitHub Action by Provider

The Claude Security GitHub Action can reach models through the Claude API or through clouds such as Amazon Bedrock and Microsoft Foundry. Some failures have general fixes, and some have provider-specific additions.

**General fixes**

- A scan that fails within seconds of its start calls for a check that the account serves the models.
- A job that times out can be given a higher `timeout-minutes` (360 at most) or more `scan_agents`, the number of agents that may run at once. Lowering `scan_effort` or `change_scan_effort` also helps, as does `suggest_patches: false`.
- TLS errors from your own certificate authority are fixed by copying its file, with `sudo`, to `/usr/local/share/ca-certificates/` as a `.crt` file and running `update-ca-certificates`.

**Claude API**

When the step "Get the Claude API token" fails, the Claude Console's Authentication events tab gives the reason. A 401 with no entry there usually means a wrong rule ID. The reason `match_subject_prefix` means a wrong subject pattern.

**Amazon Bedrock**

When raising `timeout-minutes`, also raise `role-duration-seconds` and the role's maximum session duration.

**Microsoft Foundry**

For an early failure, check that the models are deployed in the resource that `foundry_resource` names. The error `AADSTS70025` at `azure/login` means the application has no federated credential, and that step's log prints the subject that it sent.